**Q: I remember the claim-chart skill in claude-for-legal tying willful infringement to *Halo* and treble damages. Do I have that right?**

You do. For willful patent infringement, the `/claim-chart` skill in Anthropic's claude-for-legal repository cites *Halo Elecs., Inc. v. Pulse Elecs., Inc.*, 579 U.S. 93 (2016), and notes that treble damages come under §284. Willfulness is one of four items in Step 5 of the patent workflow, next to induced, contributory and divided or joint infringement. That step belongs to infringement charts only, and its instruction to Claude is to flag willfulness without giving an opinion on whether it exists.